**Q: I'm iterating on a schema and would like to test it against Claude from my terminal before writing any SDK code. I already have `ant` installed. What's the command?**

Use `ant messages create` and give it the request body as YAML, for example through a heredoc. Structured outputs, which make Claude's response follow a JSON schema, are configured under `output_config`, then `format`, with `type: json_schema` and the `schema` itself:

```bash
ant messages create <<'YAML'
model: claude-opus-5-6
max_tokens: 1024
messages:
  - role: user
    content: Order note from Priya Nair, gift wrap please.
output_config:
  format:
    type: json_schema
    schema:
      type: object
      properties:
        customer: {type: string}
        gift_wrap: {type: boolean}
      required: [customer, gift_wrap]
      additionalProperties: false
YAML
```

The body also carries `model`, `max_tokens` and `messages`. The JSON comes back in the response's text content block. Every object needs `additionalProperties: false`, and unsupported schema features return a 400 error.